`kb-churn-signals` is a playbook in the mock sales knowledge base of the Account Intelligence breakout in Anthropic's agent-sdk-workshop. It lists "executive sponsor departure" as the #1 leading indicator of churn, and that ranking holds regardless of usage metrics. The reasoning is that usage is a lagging indicator, while losing the internal champion is a leading one.